A literacy specialist prepares vocabulary support and catch-up sessions. She wants to know whether a curriculum library connected to Claude offers anything at the level of individual lessons, and anything on key terms, common errors and earlier learning.

The tool list for the Oak National Academy connector, shown on its Claude marketplace listing, has both groups. Tools are the named functions that the connector offers to Claude. The lesson tools are:

```
get-lessons-assets
get-lessons-quiz
get-lessons-summary
get-lessons-transcript
```

The keyword and graph tools are:

```
get-keywords
get-keyword-graph
get-misconception-graph
get-prior-knowledge-graph
```

These names line up with content that the listing describes, such as keywords, common misconceptions, prior knowledge requirements and quiz questions. She connects Oak through "Add to Claude," bearing in mind Oak's caution that Claude will not always draw on its content.